"I don't want an automated tool rewriting our order system with nobody checking along the way," says Amara, an engineering manager at a furniture retailer. She also wants to know what the tool connects to when it does the work.

Both questions have an answer in the marketplace listing for AWS Transform, a Claude plugin for moving codebases to AWS. The plugin connects to the AWS Transform MCP server, and it uses that connection for three things: running assessments, generating migration plans, and executing transformations.

According to the listing, all of this happens "with human-in-the-loop checkpoints at every stage." Human-in-the-loop means that a person takes part in the process. For Amara's order system, someone on her team would be involved when the code is assessed, when the plan is drawn up, and when the transformation is carried out.